Short prompts and very long prompts do not cost the same per token on every Claude model. For a model where prompt length moves the price, a single figure obtained by dividing cost by usage from the Usage and Cost Analytics API should be held back until it has been verified. The verification is a comparison against Anthropic's Pricing page, which describes this length-dependent arrangement as long context pricing.